**Protecting environment files and lock files in Claude Code**

Lock files should only change through the package manager, and edits to environment files risk exposing secrets by accident. For these reasons a Claude Code hook, a command run automatically on an event, can block such edits. Finding lock files in a project prompts a recommendation to block lock file edits, and finding `.env` files prompts a recommendation to block `.env` edits. Both rules appear in the quick reference that Claude uses in the claude-automation-recommender skill of the claude-code-setup plugin.